**Why `C:\project\.env` slips past a slash-splitting hook**

A Write or Edit call to `C:\project\.env` on Windows goes unblocked when a Claude Agent SDK hook finds the file name by splitting on `/`, because Windows `file_path` values contain backslashes. Paths ending in `/.env` are denied in any letter case, since the name is lowercased before comparison. This is the behavior of the TypeScript `PreToolUse` callback `protectEnvFiles`, registered with the `"Write|Edit"` matcher:

```typescript
const protectEnvFiles: HookCallback = async (input, toolUseID, { signal }) => {
  const preInput = input as PreToolUseHookInput;
  const toolInput = preInput.tool_input as Record<string, unknown>;
  const filePath = toolInput?.file_path as string;
  const fileName = filePath?.split("/").pop();

  if (fileName?.toLowerCase() === ".env") {
    return {
      hookSpecificOutput: {
        hookEventName: preInput.hook_event_name,
        permissionDecision: "deny",
        permissionDecisionReason: "Cannot modify .env files"
      }
    };
  }
  return {};
};
```